**Q: One phase of my Claude Managed Agents workflow run opened, created no threads, and the final answer looked thin. I've had the agent print the workflow. Where do I look?**

Check how data moves between phases. A dynamic workflow in Claude Managed Agents (beta) is written by the agent, and two structural flaws are worth hunting for. The first is a phase that depends on a list that can be empty, such as a verification phase that iterates over findings when there may be none. The second is values that one phase returns and no later phase uses or checks.

The printed text is the agent's own copy, not a record, so compare its phase names with the run's `workflow_run.created` event, which cuts names to 64 characters.